**What being a public client means for Claude's refresh tokens**

Claude is a public OAuth client when it registers through Dynamic Client Registration (DCR), and normally also when it uses a Client ID Metadata Document (CIMD). OAuth 2.1, in a requirement that the MCP authorization spec adopts, says such clients' refresh tokens have to be sender-constrained or rotated. To avoid refresh failures, a connector should issue a fresh refresh token and retire the old one, delivering the new token in the same response that does the retiring. This practice is refresh token rotation.